**Okay, so joining meetings from my Unreal app makes sense to me, but now I want the app to actually start a meeting as the host. Is there some extra token I need for that?**

There is: `ZOOM_ZAK`, the host authorization token. The partner-built Zoom plugin in the anthropics/knowledge-work-plugins repository lists it in its Unreal Meeting SDK environment variables reference as required for "Host start", meaning the case where a meeting is started as host.

You obtain it through the Zoom REST API token flow. That differs from `ZOOM_SDK_KEY` and `ZOOM_SDK_SECRET`, which come from the Meeting SDK app's App Credentials in Zoom Marketplace. The host role in the signature is set separately through `ZOOM_ROLE`, where `1` means host and `0` means attendee.